**Suppose the case I cited can't be pulled up during the review. I'd guess the privilege-log-review skill won't mark it as confirmed just because it looks right?**

Your guess is right. Under the privilege-log-review skill in Anthropic's claude-for-legal litigation-legal plugin, when the text behind a citation is unavailable, Claude is told to say "could not check" and never "confirmed." The skill gives its reason directly: a false positive is worse than a "couldn't check," because it lets a bad cite through. Citations in that position are counted separately in the coverage report as ones that could not be retrieved, with a note to verify them manually.